As a safety net, the developer of an e-bike support chat wants two layers. The app would summarize whenever a repair topic closes, and the API would also shrink the history by itself if a later topic ran very long.

The first layer is on-demand compaction (beta, header `compact-2026-09-04`), which returns a signed `compaction` block that opens `messages` from then on. The second is threshold compaction, identified as `compact_20260112`. They do not stack: threshold compaction cannot run on a request that carries a signed block, and once the app continues from a summary, its requests carry one.

The app can supply its own net. After each completed turn, it adds `input_tokens` and `output_tokens` from the last response's `usage` (plus both cache token counts when prompt caching is on), compares the sum with a limit below the context window, and compacts again. Only the newest block is sent afterward.